**"Yes (qualified)"**

"Yes (qualified)" is one of three values in the Claude API feature eligibility tables, which rate features for legacy zero data retention, Enterprise Frontier Safeguards ZDR (beta) and HIPAA readiness. It means that your prompts and Claude's outputs are not stored, while a bounded technical artifact is retained briefly so that the feature can function. The table's Details column names the artifact for each feature with this value.